**Q: When the Claude API pauses a server-tool turn, can I tidy the response before sending it back, say by keeping only the text blocks?**

No, send it back exactly as it came. A response with `stop_reason: "pause_turn"` means the server-side tool loop hit its iteration limit. To continue, add the whole response to `messages` as a new assistant message with no edits, then issue the request again. The server picks up from the point where it paused. In Python:

```python
messages.append({"role": "assistant", "content": response.content})
response = client.messages.create(
    model="claude-opus-5-6", max_tokens=16000, messages=messages, tools=tools
)
```

Filtering down to text would remove the trailing `server_tool_use` block, which is what the API detects in order to resume. Once a response has included a `container`, also pass the last `container.id` as `container`.